# Design note: choosing tools for a reminder assistant on the Claude API

**Goal.** A user describes a reminder in plain language, possibly with a relative date, and a Python application built on the Claude API sets it. This design follows the reminder system in the Claude Academy course "Building with the Claude API". A tool here is a function in the application that Claude can ask to have called, presented to Claude through a schema.

**Tool set.** Three capabilities are needed, each for its own reason:

| Tool | Why it exists |
|---|---|
| `get_current_datetime` | Claude needs to know the current date and time. |
| `add_duration_to_datetime` | The course notes that Claude isn't perfect at date and time addition, so code does the calculation. |
| `set_reminder` | The application needs a way to set the reminder. |

**Exposure to Claude.** The three schemas travel together in the `tools` list of a single request. Inside the conversation loop, `run_conversation`, the course's `chat` helper is called like this:

```python
response = chat(messages, tools=[
    get_current_datetime_schema,
    add_duration_to_datetime_schema,
    set_reminder_schema
])
```

With this list, Claude knows about all three tools it can use during the conversation.

**Acceptance test.** To exercise several tools together, the test prompt should be one that needs more than one of them. The course uses this wording:

> Set a reminder for my doctors appointment. Its 177 days after Jan 1st, 2050.

The request calls for two operations in order. The date has to be worked out with `add_duration_to_datetime`, and the reminder then has to be created for that date with `set_reminder`.